A weather-alert product is sold in two editions, one reaching Claude through Claude Platform on AWS and one through Claude Models on Google Cloud (Anthropic managed). Its developer planned to reuse one Anthropic login for both infrastructure configurations.

The Anthropic Terraform provider (`anthropics/anthropic`, in beta) authenticates with the cloud's own credentials on these platforms, not with Claude API credentials, and it refuses `profile` and `organization_id`. Each edition gets its own block, shown with declared input variables.

For AWS:

```hcl
provider "anthropic" {
  platform       = "aws"
  aws_region     = var.aws_region
  aws_account_id = var.aws_account_id
  workspace_id   = var.workspace_id
}
```

For Google Cloud:

```hcl
provider "anthropic" {
  platform             = "google_cloud"
  google_cloud_project = var.google_cloud_project
  workspace_id         = var.workspace_id
}
```

Fewer resources are available on both platforms, so the developer checks the Terraform provider docs for what each one supports.